**On-call runbook: limit alerts for a non-promptable Claude parking-permit finder**

*Scope.* This service calls the Claude API to tell residents which parking permit fits their street. It's a non-promptable offering, so our product enforces limits on what end customers send and see. Use this runbook when an alert suggests those limits are slipping.

**Alert 1: the screening step is down.** A lightweight model checks both directions of traffic, the resident's request and Claude's reply, and anything outside the permit task is declined. Restore both checks, not just the inbound one. For ways of checking what end customers send, consult Anthropic's guide "Mitigate jailbreaks and prompt injections."

**Alert 2: a reply went past the limit.** Monitoring exists to catch these, for example a cover letter where a permit type was expected. Save the exchange and find out how it got through.

**Alert 3: one account keeps probing.** Repeated attempts to get around the limit call for throttling or blocking that account.

**Alert 4: traffic arrived by an unexpected route.** List every way to reach Claude, including the website, the kiosk and our own API, and confirm that each applies the limit. The typical case is a web app with a limit sitting beside an API without one. In that state the offering might still be promptable.

**Escalation.** Each confirmed gap gets a fix. When the team can't deliver that fix promptly, tell the product owner that the offering is to be treated as promptable. The obligations that follow are listed in "Requirements for promptable and non-promptable offerings."